The eval deliverable in the claude-api skill's build-eval workflow is `report.html` as generated by one of the skill's report builders, which run under `node` or `bun`. Raw JSON is never shown to the user as the result, and an HTML page is never hand-rolled. If the machine has neither runtime installed, the deliverable changes to a markdown table computed from `results.jsonl`, the runner's per-case rows, handed over together with the trace file paths.